Strong batch effects across technologies have a dedicated answer in the scvi-tools skill of Anthropic's bio-research plugin: its decision tree sends that case to sysVI, described in `references/batch_correction_sysvi.md`. An analysis that needs RNA velocity, which the skill associates with transcriptional dynamics, follows another branch of the tree and ends at `references/rna_velocity_velovi.md` and the veloVI model.